**From a workflow need to the right component type**

Consider four requests for a Claude Enterprise plugin, the package that extends Claude for members. "Run this step by itself just before Claude uses a tool" describes an action tied to a session event, which is a hook. "Let me reuse this prompt by typing `/` and a name" calls for a command. "Give Claude a helper with separate instructions for part of the job" is met by an agent. "Have Claude pull in these instructions and files whenever the task needs them" describes a skill.